**Q: I assumed the claude-tag-plugins code of conduct stops at the project's own spaces. Does it reach any further?**

It does reach further. The Code of Conduct for anthropics/claude-tag-plugins applies within all community spaces, and it also applies when an individual is officially representing the community in public spaces. Three examples of such representation are given: using an official e-mail address, posting via an official social media account, and acting as an appointed representative at an event, whether that event is online or offline. Someone appointed to represent the community at an in-person event, for instance, remains under the Code while doing so.